Silencing Claude Tag in Slack group DMs always silences it somewhere else as well, because group DMs have no dedicated setting. An organization that can give up one-to-one DMs with Claude turns off **Allow direct messages**. One that can give up Claude in the workspace's channels turns off the **Enable Claude Tag** switch covering that workspace, which ends replies in the channels that follow the switch.